Dmitri does IT support for small shops. A florist has asked him to look over a business connector she wants to use with Claude, and he starts by writing down every tool it exposes so he can recognize the names later.

The connector is the Zoho Solo MCP connector, also called the Zoho Solo MCP Server, which lets AI assistants manage day-to-day business operations using natural language. Its Zoho Solo listing in the Claude marketplace shows four tools:

```
ZohoMCP_executeTool
ZohoMCP_getFeatures
ZohoMCP_getSchema
ZohoMCP_listTools
```

All four names begin with the prefix `ZohoMCP_`. Dmitri copies them exactly, keeping the capital letters in `executeTool`, `getFeatures`, `getSchema` and `listTools`, and his note for the florist records a total of four tools.